Your back end is one of three participants in Sign in with Claude (Claude Platform, beta); the user's browser and `auth.claude.com` are the others. It performs five steps: redirect the browser with a PKCE code challenge (a hash of a random code verifier), check `state` and `iss` on the callback, send the code and code verifier, validate the ID token that comes back, and create or link the account. The whole sequence repeats each time a user clicks the sign-in button.